Claude Duet was examined by red teams, groups that attack a system to find weaknesses, which tested whether it would leak information, act without approval, or follow malicious prompts. Anthropic also built a threat model of the whole system, across the repositories and trust boundaries it touches. Each new Claude Duet credential feature is red-teamed on an isolated rig before it ships to anyone.